**Briefing: Perseus Vault's Tools, Data Handling and Setup**

**Subject.** Perseus Vault, a plugin on the Claude marketplace that lets Claude keep memory between sessions.

**What an agent can do with it.** The plugin's tool count is 122, and its listing calls them canonical MCP tools. MCP stands for Model Context Protocol, through which an agent calls tools. With them an agent can remember, recall and search, link entities (the items held in memory) to one another, traverse a knowledge graph and manage state. Search is hybrid: FTS5 full-text search is combined with dense vector search. A bi-temporal journal with an audit trail is also part of the tool set.

**How stored data is protected.** Encryption at rest uses AES-256-GCM. For fresh installations it is switched on by default.

**Where it runs.** The listing claims that Perseus Vault is fully local. In its words, the software "never phones home," and it adds that there is no telemetry and that the product is air-gapped by default.

**How it is obtained.** The install script lives in the GitHub repository Perseus-Computing-LLC/perseus-vault. A single shell command fetches and runs it:

```sh
curl -sSf https://raw.githubusercontent.com/Perseus-Computing-LLC/perseus-vault/main/scripts/install.sh | sh
```

**Key identifiers.** The tool count is 122, the cipher is AES-256-GCM, the search methods are FTS5 plus dense vector, and the repository owner is Perseus-Computing-LLC.